# Design note: replacing our subagent prompt folder with a Claude Code workflow

**Context.** Our repository holds a folder of subagent prompts that together orchestrate a code review. We want that orchestration as a dynamic workflow, a JavaScript script that Claude writes and a runtime executes across many subagents. Workflows are available on all paid plans, with Anthropic API access, and on Amazon Bedrock, Google Cloud's Agent Platform, and Microsoft Foundry. Members on Pro turn them on from the Dynamic workflows row in `/config`.

**Conversion.** No manual rewrite is needed. When an orchestrator already exists in another form, such as a folder of subagent prompts or a skill that fans work out, you can point Claude at it and ask for a workflow that does the same thing.

**How we ask.** Claude writes a workflow in one of two ways. A prompt can request it, in plain words or with the keyword `ultracode`. Alternatively, `/effort ultracode` has Claude plan a workflow for every substantive task in the session. The conversion is one task, so we request it in a prompt. Afterward we save the run and invoke it as an existing workflow command, the same way we run the bundled `/deep-research`.

**Side effect to manage.** Our migration notes mention the keyword often, and prompts about those notes should not launch workflows. The conventions are:

- Put the word in backticks while typing, as in this plain search request:

  ```text
  find every file that mentions `ultracode`
  ```
- If the terminal already highlights it, press `Alt+W` (`Option+W` on macOS with Option as Meta), or press Backspace right after the word.
- Anyone who never wants the trigger turns off **Ultracode keyword trigger** in `/config`, which applies to every prompt.